A product engineer at a recipe site is asked to improve the search box. Some visitors type exact words such as "lentil soup," while others describe a mood such as "something warm for a rainy night." The recipes are stored in MongoDB Atlas, and she wants to understand her options before building anything.

The `mongodb-search-and-ai` skill in the MongoDB Atlas (Managed MCP) plugin for Claude covers search in MongoDB. Its description names three kinds: Atlas Search, which is full-text; Vector Search, which is semantic; and Hybrid Search. The description also sets a broad trigger, saying to use the skill "for ANY question about MongoDB search," including open-ended ones. The engineer therefore does not need to have chosen an approach first. A general question about how full-text, semantic, and hybrid search would suit her recipe site is within the skill's stated scope.